**Can the astronomy club keep the model it already tuned for?**

An astronomy club's observing-log tool has prompts written for `claude-sonnet-4-6`. The volunteer who maintains it wants an agent whose commands run on the club's own computer, and asks whether that forces a model change or a different platform.

Self-hosted workers for Claude Managed Agents fit: processes the club runs itself to claim sessions from a queue. Deploying them is in beta on both the Claude API and Claude Platform on AWS, with the beta header `managed-agents-2026-04-01`.

The existing model can stay, because `claude-sonnet-4-6` is supported. Supported models also include, among others:

- `claude-fable-5-2` and `claude-mythos-5-2`
- `claude-opus-5-6`, `claude-opus-4-8`, and `claude-opus-4-5-20251101`
- `claude-sonnet-5-6`
- `claude-haiku-5-5` and `claude-haiku-4-5-20251001`

Two of these IDs carry a date suffix, `-20251101` and `-20251001`, which belongs to the supported name.